Fatima reported a display glitch in a top-rated Model Context Protocol (MCP) SDK on Monday. By Wednesday it had a label but no fix, and she posted that the maintainers had missed their two-day deadline.

They had met it. In the MCP SDK tier requirements, issue triage means labeling an issue and determining whether it is valid, not resolving it. The Tier 1 limit of 2 business days applies to that step.

The resolution deadline covers critical bugs, which are issues labeled `P0`. A `P0` is either a security vulnerability with a CVSS score of 7.0 or higher, or a core functionality failure that prevents connection establishment, message exchange, or use of tools, resources and prompts. Tier 1 SDKs resolve those within 7 days and Tier 2 SDKs within two weeks. Fatima's issue is not labeled `P0`, so that clock doesn't apply.